**Must every customer re-link after an operator swap?**

*We have a lot of linked customers, and I dread contacting all of them because we changed the operator service account on our Linked billing app.*

You may not need to contact them all. In Linked billing (beta), the operator service account is the account that bills your linked customers, and recovery from changing it has two parts.

First, make your back end authenticate as the new operator service account. That account must be a member of the app's default workspace, where requests with customers' own access tokens run.

Second, link again each customer whose tokens you use. Customers whom you bill only as the operator service account need nothing more. This applies to a change only: if the earlier account was archived while it was the operator, every customer has to link again.